To skip setting up a profile, the maintainer of a museum audio-guide assistant plans to put `ANTHROPIC_FEDERATION_RULE_ID` and its companion variables into a GitHub Actions workflow and run `terraform apply` from there.

With the beta Anthropic Terraform provider (`anthropics/anthropic`) on the Claude API, that shortcut breaks. `terraform apply` connects to the API twice. Where the API accepts an identity token only once, as on GitHub Actions by default, the federation environment variables fail, because nothing has kept the access token for the second connection. A Workload Identity Federation profile saves that access token, so the second connection can use it.

The workflow should therefore leave the federation variables out and select a federation profile with `ANTHROPIC_PROFILE`:

```bash
ANTHROPIC_PROFILE=audio-guide-ci terraform apply
```